**Replacing issuers, redirects and connection tests**

Running setup again with a different issuer should leave the customer's workspace with the new issuer in place of the ones it had. Redirects that return to Claude should each include `iss`, matching what the server's metadata advertises. **Test connection** should pass for an administrator whether the issuer is Claude or the customer's identity provider. A connector developer verifies these three behaviors before launch for express admin setup, the flow in which Claude sends the issuer to the server. It is part of Enterprise Managed Auth (auto-connect) on Claude Team and Enterprise plans.